**We'd like agent commits attributed to "Release Bot". Is changing the author name enough on our self-hosted Claude Managed Agents server?**

Change the email address along with it, because the two settings are set together. `git.commit_author_name` (`CMA_GIT__COMMIT_AUTHOR_NAME`) holds the author name on the agent's commits and defaults to `Claude`. `git.commit_author_email` (`CMA_GIT__COMMIT_AUTHOR_EMAIL`) holds the author address and defaults to `noreply@anthropic.com`. Put `Release Bot` and the address you want in the settings file, then restart. With Docker Compose, run these from the directory that holds the file, and check that the second command shows `healthy`:

```bash
docker compose restart cma-server
docker compose ps cma-server
```